**Q: I figured the incident.io connector in Claude only has a tool to list follow-ups, and nothing for the catalog. Have I got that right?**

That is mistaken on both counts. For follow-ups, the incident.io connector's Claude marketplace listing shows four tools: `follow_up_create`, `follow_up_list`, `follow_up_stats` and `follow_up_update`. Listing is one of them, next to tools named for creating, updating and stats. For the catalog, it shows three tools: `catalog_entry_list`, `catalog_entry_show` and `catalog_type_list`. Two of those are named for catalog entries and one for catalog types. The listing's description mentions both areas as well, saying that you can track follow-ups and browse your catalog.